**`grade` as a metric dict, with `explanation` beside it**

`grade` holds a case's scores in `results.jsonl`, the per-case results file of a `/claude-api hillclimb` loop on a Claude-powered app. An eval with several metrics uses a `{metric_id: number}` dict; a plain bool or number is accepted too. Its optional sibling `explanation` maps metric ids to the judge's reasoning and is meant for judge-kind metrics.

```json
{ "grade": {"pass": 1, "quality": 7.2, "verbosity": 3.0},
  "explanation": {"quality": "Cites two sources; balanced."} }
```

Here only `quality` carries reasoning, under the same id it has in `grade`.